**Q: My merged agent scored worse than the old pair. I figure I patch the prompt right away and rerun under the same variant, since it's part of the same merge?**

Anthropic's single-agent-loop-kit handles both points differently. Its merge step says to read the traces of the tasks that got worse before changing anything. The usual causes it names are a rule lost in the merged prompt, or a tool description that no longer says when to use it. Claude recommends a fix, and if the person agrees, makes it and reruns as the next variant (the next scored version of the system). "A fix is a change like any other: its own variant, its own comparison." If the result is still worse after a fix, Claude recommends reverting and notes what it learned in `PLAN.md`.